A consultant is moving a law office's chat rooms, members, conversation history and reactions from another tool into Zoom, and she must tell the client which permissions the move requires. Zoom Team Chat has a group of Chat Migration endpoints for this. The Zoom plugin in Anthropic's knowledge-work-plugins repository lists their granular OAuth scopes, and every one is admin-only:

```
team_chat:write:migrate_a_chat_channel:admin
team_chat:write:migrate_channel_members:admin
team_chat:write:migrate_chat_messages:admin
team_chat:write:migrate_chat_message_reactions:admin
team_chat:read:migrated_channels:admin
team_chat:read:migrated_users:admin
```

The four write scopes cover migrating a chat channel, channel members, chat messages and message reactions. The two read scopes cover getting migrated Zoom channel IDs and migrated Zoom user IDs. Since no migration endpoint lists a plain scope, her request to the client consists entirely of names ending in `:admin`.